**`IMeetingBOControllerEvent` as the first step for Zoom breakout rooms**

`IMeetingBOControllerEvent` is the interface to implement first when managing breakout rooms (BO) in the Zoom Windows Meeting SDK, because it receives the role assignment callbacks. The example listener in the partner-built Zoom plugin, from Anthropic's knowledge-work-plugins repository, is a class named `BOControllerEventListener`. It includes the v2 breakout rooms header and uses the SDK namespace:

```cpp
#include <meeting_service_components/meeting_breakout_rooms_interface_v2.h>

using namespace ZOOM_SDK_NAMESPACE;

class BOControllerEventListener : public IMeetingBOControllerEvent {
```